**Q: I use direnv, and when Claude `cd`s into another folder in Claude Code I'd like my environment handling to react. Which hook?**

`CwdChanged` fits this case. It is a Claude Code hook event that fires when the working directory changes, for example when Claude executes a `cd` command. It is useful for reactive environment management with tools like direnv: you attach a handler, and Claude Code runs it automatically on the directory change, passing JSON context about the event (on stdin for a command hook).

A similarly named event, `DirectoryAdded`, covers something else. It fires when a working directory is added mid-session, whereas `CwdChanged` tracks a change of the current working directory.